**I'm new to running our Claude for government organization. A colleague is back from a long absence and her account was deactivated, but I can't even find her in the user list. How do I bring her back?**

On the **Users** page of the organization admin portal, open **Filters** and turn on **Show deactivated** so that deactivated accounts are included. Then open the **…** menu on her card and select **Reactivate**. If the menu says **Managed by your identity provider**, reactivate her in your directory instead.

Her account keeps its role but not its seat tier. The role governs what she can do in the admin portal, while the seat tier controls which Claude models she can use and how much. Use the **Seat tier** dropdown to assign her a tier again.